Your loop answers every custom tool call, but what about a paused call to a built-in or MCP tool? In Claude Managed Agents such a call waits for your decision under `always_ask`, or under `auto` with no determination, and a custom-only loop never replies to it. This TypeScript addition does, using your own `approve` function, which must never allow every paused call:

```typescript
if ((event.type === "agent.tool_use" || event.type === "agent.mcp_tool_use")
    && event.evaluated_permission === "ask") {
  const result = (await approve(event)) ? "allow" : "deny";
  await client.beta.sessions.events.send(session.id, {
    events: [{ type: "user.tool_confirmation", tool_use_id: event.id, result }],
  });
}
```

The missing piece is the `ask` branch for `agent.tool_use` and `agent.mcp_tool_use`.